**Q: I'm searching my traces for `anthropic.beta.sessions.events.send` after sending a Managed Agents event and getting nothing. What's the span called?**

Search for `anthropic.sessions.events.send`. The anthropic SDK names each OpenTelemetry request span `anthropic.` followed by the API method with dots, and it leaves out `beta`. Two examples from the Python SDK:

- `client.messages.create()` produces `anthropic.messages.create`.
- `client.beta.sessions.events.send()` produces `anthropic.sessions.events.send`.

To work out any other name, take the method path after `client.`, remove `beta`, and put `anthropic.` in front. Span names and attributes are the same across the official SDKs. Tracing is in beta, though, so names can change between versions, which matters for saved queries and alerts when you upgrade.